**Q: A coworker told me prompt caching makes every Claude API call faster and cheaper. Should I expect that across my whole app?**

Only where content repeats. Prompt caching has two real benefits: requests that use cached content execute more quickly, and you pay less for the cached portions of those requests. Both come from reusing the preprocessing Claude already did on input it has seen before. A request made up of brand-new content has nothing in the cache to reuse, so the feature is beneficial only when you repeatedly send the same content. Look through your app for calls that resend identical material, such as several questions about one large document. The speed and cost improvements will show up on those calls.